Keeping a speaker in shot calls for reframing, and changing a video's look calls for a color grade. Both appear, along with background removal, among the abilities claimed by an AI video editor in the Claude marketplace. Its listing also covers text and audio: word-by-word captions, animated titles, music, sound effects and a voiceover. The editor making these claims is Cardboard.